**How do I turn an ordinary Java method into something the model can call through my Spring AI MCP server?**

What you want is a tool, which in the Model Context Protocol (MCP) is a function that the LLM can call with user approval. In a Spring AI Java MCP server, you define one by annotating a method with `@Tool` and supplying a `description`. The weather server's forecast tool looks like this:

```java
@Tool(description = "Get weather forecast for a specific latitude/longitude")
public String getWeatherForecastByLocation(
    double latitude,
    double longitude
) {
    // Returns the detailed forecast
}
```

Spring AI's `@Tool` annotation makes MCP tools easy to create and maintain. In the weather server, this method sits in the `WeatherService` class.